**Is "Naive RAG" something different from basic RAG?**

*I keep seeing both terms and figured "naive" meant some broken variant I should avoid. What's actually in it?*

They name the same thing. The Claude Cookbook's Contextual Retrieval guide (September 2024) describes basic RAG (retrieval augmented generation) as a bare-bones approach that many in the industry sometimes call "Naive RAG". The pipeline has three steps:

1. Chunk documents by heading, so that each chunk contains only the content of its subheading.
2. Embed each document, turning its text into a vector.
3. Use cosine similarity to retrieve documents in order to answer the query.

The guide sets up this basic pipeline first to establish a performance baseline, then demonstrates improvements such as Contextual Embeddings, which add relevant context to each chunk before it is embedded.